Library internals in the Anthropic Python SDK are parts of the `anthropic` package that may be technically public but are not intended or documented for external use. The SDK may change these internals in a backward-incompatible way and release the result as a minor version, as an exception to the Semantic Versioning (SemVer) conventions it generally follows. Code that relies on such internals can break without a major version bump.